**We've run verification flows for years, and ours have to take different paths depending on results. Does the Didit plugin for Claude let me build something like that, or does it only run one-off checks?**

It goes beyond single checks. Per Didit's Claude marketplace listing, the Didit MCP server lets you build verification workflows with conditional branching and webhooks, and conditional branching is the feature that matches your need for different paths. The listing also says that you can create verification sessions and manage them through the same server. Both capabilities belong to the identity and fraud stack that the server opens to Claude in natural language.